Solar installers use a proposal-writing tool whose back end calls the Claude API over plain HTTP. Several installers have agreed to cover their own usage, and the developer needs a checklist for the function that builds requests.

Linked billing (beta) lets a customer's Claude organization pay for requests that you send as your operator service account. A request billed to an installer needs all three of these:

1. The `anthropic-user-profile-id` header, set to the user profile that holds that installer's connection
2. The `user-profiles-billing-2026-10-01` beta header
3. This field in the request body:

```json
"billing_policy": {"type": "billing_policy", "bill_to": "user_profile"}
```

The first item deserves its own check before every send. If a proposal for one installer goes out with a different linked installer's profile ID, Anthropic charges that second company's organization. No error reveals the mix-up.